The Python Agent SDK, Anthropic's library for interacting with Claude Code from Python, ships as the `claude-agent-sdk` package. Install it inside a virtual environment in three steps: create the environment, activate it, and then run pip.

```bash
python3 -m venv .venv
source .venv/bin/activate
pip install claude-agent-sdk
```

The first two steps matter. Recent Debian, Ubuntu, and Homebrew Python installs reject `pip install` against system Python and stop with `error: externally-managed-environment`.